**My workflow has to use a different `tool_choice` for its final step. I can't avoid it. Any advice on where the cache markers should go?**

Consider putting your `cache_control` breakpoints ahead of the point where `tool_choice` varies. In the Claude API, a changed `tool_choice` invalidates the messages cache, which is the last level of the prompt cache's prefix order (`tools`, then `system`, then `messages`).

For your workflow, the variation point is that final step. Identify where it occurs in the conversation and set the breakpoints earlier than that. The same advice applies whenever `tool_choice` has to vary mid-conversation.